# Worked example: repairing a `/tally` command in a mod Claude wrote

In an interactive Claude Code session with hot reloading on, a developer has Claude write a mod named `first-mod` that adds a `/tally` command. A mod answers its commands through a `command.run` hook.

**Step 1: no answer.** Running `/tally` returns `first-mod registered /tally but no answer came back`. This reply, like `no command.run hook answered it`, has two possible explanations. Either no hook answered (the module lacks a `command.run` hook, its filter names another command, or it returned `next(e)`), or Claude Code skipped the hook.

**Step 2: find the reason.** The module does have a `command.run` hook for `/tally`, so the developer looks for a `hook skipped` line naming `command.run`, which states why. A mod test that runs `/tally` would fail with that same reason. In this case the hook passes `focus: false` to `$.ui.open`, one known way to get a hook skipped. The developer asks Claude to change it.

**Step 3: the change doesn't load.** The transcript shows the mod's name followed by `This mod's change didn't load, so the earlier version is still running: <reason>.` Had the old version been lost as well, the line would have read `This mod didn't load, and the earlier version is no longer running: <reason>.` Claude sees neither line, so the developer pastes the full text into the next message along with the request for a fix.

**Step 4: confirm.** After a failed reload, the repair is to correct what the reason names and save the change. The developer waits for a `reloaded` line, which shows that the mod loaded, and then runs `/tally` again.